**Quick one for an admin runbook: which console manages each Claude offering on Google Cloud?**

Claude Models on Google Cloud (Anthropic managed) is managed in the Claude Console at `platform.claude.com`, and you open that console from the Google Cloud console. Claude Models on Google Cloud (Google managed) is managed in the Google Cloud console itself. Your runbook can also say where each offering appears in the Google Cloud console: the Anthropic managed offering is the option labeled **Anthropic managed**, and the Google managed offering appears as Claude models in Model Garden. Admins start in the Google Cloud console either way, and those on the Anthropic managed offering continue to the Claude Console.